A team that needs to archive a generated design or use it elsewhere can save it as an HTML, PDF, PNG, or ZIP file. The same design can instead be handed off to Claude Code or sent to one of the supported partner tools. All of these options for getting work out are part of Claude Design.